**Keeping the lambda and still catching async pagination errors (Java)**

An anonymous handler class is not the only way to learn how an asynchronous listing of message batches ended. Code that already uses futures can keep a short per-item lambda and check the outcome in a `whenComplete` callback, where an `error` other than `null` shows that the Claude API pagination failed. The link between the subscription and that callback in the Anthropic Java SDK is `onCompleteFuture()`, the futures-based alternative to `AsyncStreamResponse.Handler`.

```java
client.async().messages().batches().list().thenAccept(page -> page.autoPager()
    .subscribe(batch -> {
        System.out.println(batch);
    })
    .onCompleteFuture()
    .whenComplete((unused, error) -> {
        System.out.println(error != null ? "Failed: " + error : "All batches read");
    }));
```